`Registered: runner_id=<runner-id>` is the line a Claude Code self-hosted runner logs once it has registered with its environment. The runner, a process you deploy to execute cloud sessions on your organization's infrastructure, then begins polling for work. For someone who can't open the **Cloud environments** admin page on claude.ai, this line gives the same confirmation that the page's status does. Self-hosted environments are offered in public beta on Team and Enterprise plans.